**Key rotation is switched off on the KMS key I made for our EFS bucket, yet the test went green. Is rotation optional?**

A green result tells you nothing about rotation. For Enterprise Frontier Safeguards (EFS, in beta) customer-owned storage on Amazon S3, the Claude Console's **Test setup** check only confirms that Anthropic can use the key through Amazon S3. It never inspects the key's policy or its settings. The CloudFormation template's key has rotation on, so yours should too.

When you build with your own tooling, compare three things with that template by hand: the key's policy and settings, the S3 Inventory configurations, and the rest of the bucket policy. In the bucket policy, **Test setup** examines just the two statements that refuse other setups' roles.